# Letter to a New Teammate: Pick the Model Before the Session Starts

Welcome aboard. You asked why our launcher for Claude Managed Agents (beta) demands a model choice up front and offers no "switch model" button later.

The platform allows no such switch. After a session is created, `tools` and `mcp_servers` are the only parts of its agent configuration that can be updated. If a session should use a `model`, `system` or `skills` value that differs from the saved agent's, we pass it as an agent configuration override in the creation request. A session started on `claude-haiku-5-5` therefore stays on it, and running the job on `claude-opus-5-6` means creating another session.

The launcher's dropdown holds the models supported for session operations:

- `claude-fable-5-2`, `claude-mythos-5-2`
- `claude-fable-5-1`, `claude-mythos-5-1`
- `claude-fable-5`, `claude-mythos-5`, `claude-mythos-preview`
- `claude-opus-5-6`, `claude-opus-5-5`, `claude-opus-5`
- `claude-sonnet-5-6`, `claude-sonnet-5-5`, `claude-sonnet-5`
- `claude-haiku-5-5`, `claude-haiku-4-5-20251001`
- `claude-opus-4-8`, `claude-opus-4-7`, `claude-opus-4-6`
- `claude-sonnet-4-6`, `claude-opus-4-5-20251101`

You also asked what to do when instructions need adjusting halfway through, say to tell the agent to write its summaries as bullet lists. The configured `system` field cannot be edited for as long as the session lives. What you can do is send a `system.message` event, which appends system-level guidance to the session in progress. That event works only on models that support it, so confirm support for the model you picked and do not infer it from the list above. When you already know that the guidance is needed, put it in the `system` override at creation.